Before writing any code, Ingrid lists the ways people will interact with her team's release agent: confirming a file deletion, picking between two approaches, typing a correction while work is underway, and filling in a deployment checklist. She wants to match each to a mechanism.

The Claude Agent SDK handles most approval and clarification scenarios with two pieces. The `canUseTool` callback receives tool calls that the permission flow hasn't already approved or denied, which suits the deletion. The `AskUserQuestion` tool carries Claude's own multiple-choice questions, which suits the choice of approach.

Two other ways to get user input cover the rest of her list. Streaming input lets users interrupt, add context, or send follow-up messages while Claude works, so it fits the mid-task correction. Custom tools handle structured input, external approval systems and domain-specific interactions, so the checklist belongs there.